**Q: My users say things like "read the README from the anthropics/anthropic-sdk-python repository" without pasting a link. Do I have to resolve the URL myself before calling the Claude API?**

Not if the request enables both the web search tool and the web fetch tool. Web search finds pages, while web fetch retrieves the full content of a webpage or PDF. When a user names a particular page or document but supplies no URL, Claude first runs a web search to locate it, then passes the result to web fetch.

The pairing works because web fetch can only retrieve URLs that already appeared in the conversation, and earlier web search results are one of the allowed sources by default. A URL that shows up only in Claude's own output does not qualify.